Two spelling mistakes are easy to make when typing the model ID of a current Claude model, and incorrect IDs cause Claude API errors. One is keeping the dot from the version number, when Claude Fable 5.1 is written `claude-fable-5-1` with a hyphen. The other is adding a minor number to a whole version, when Claude Opus 5 is simply `claude-opus-5`, alongside `claude-fable-5`, `claude-mythos-5` and `claude-sonnet-5`. These IDs are called aliases. Copy them exactly or list them in the Python SDK instead of guessing:

```python
[m.id for m in client.models.list()]
```